**Dispatcher is down, sandbox pods are gone. How do I stop the server pods for a self-hosted Claude Managed Agents upgrade on Kubernetes without hardcoding the Deployment name?**

Look the name up by its role label and store it in `$server`:

```bash
server=$(kubectl -n cma-server get deployment -l anthropic.com/role=server -o jsonpath='{.items[*].metadata.name}')
echo "$server"
```

Empty output is a sign to check that `kubectl` points to the right cluster. Once the name prints, scale that Deployment to zero and wait up to 90 seconds for the pods to be deleted:

```bash
kubectl -n cma-server scale deployment/$server --replicas=0
kubectl -n cma-server wait --for=delete pod -l anthropic.com/role=server --timeout=90s
```

You have the order right: servers stop only after the dispatcher and sandboxes have stopped in every environment.